The retention period for the last data ended a week ago, yet a few stragglers remain in the Amazon S3 bucket of an architecture firm's in-house drawing-search tool, built on Claude. The engineer's cleanup script targets each file's exact version.

That script needs changing. When preparing to delete an Enterprise Frontier Safeguards (EFS, beta) storage destination on Claude Platform, objects that are still under `slab/` or `media/` a few days after the last data's retention period has ended should be deleted without a version ID.

In this versioned bucket the prefixes don't count as empty straight away, because old versions and delete markers are included in the count. The bucket's lifecycle rules clear those, at least 3 days after each delete. The engineer therefore issues plain deletes, waits for the lifecycle rules, confirms that the prefixes are clear at the top level and under `safeguards-data/`, and then deletes the destination.